A software company's counsel has a finished review of its customer support assistant. Now sales wants to offer the assistant in a new country, and asks whether last quarter's review still covers it.

It may not. The `aia-generation` skill in the ai-governance-legal plugin of Anthropic's anthropics/claude-for-legal repository applies the regulatory regimes listed under `## Regulatory footprint` in the practice profile, `~/.claude/plugins/config/claude-for-legal/ai-governance-legal/CLAUDE.md`. The skill warns that AI legal rules, risk classifications and deployment obligations vary materially by jurisdiction and are moving fast. If the system is, or will be, deployed outside that footprint, or if a choice-of-law question is in play, the AI impact assessment may not apply as written. The skill's remedy is to re-run the assessment or expand the footprint, so the counsel should check whether the new country's regimes are listed.